# Questions about the subagents inside a dynamic workflow

A Claude Code dynamic workflow is a script, written by Claude and run in the background, that spawns subagents in parallel or in stages. The answers below assume it was launched from the Python Agent SDK, version 0.2.90 or later.

*Which tools do the spawned agents get?*
They inherit the `allowed_tools` list configured for the session. With `allowed_tools=["Read", "Write", "Edit", "Glob", "Grep", "Workflow"]` in `ClaudeAgentOptions`, that allowlist applies to each of them.

*Which permission mode do they run in?*
Subagents spawned by a workflow operate in `acceptEdits` mode.

*How many can be active together?*
Up to 16. The number is lower on machines with limited CPU cores.

*Is there a ceiling for the whole run?*
Yes, a single run may use at most 1,000 agents.

*How can their activity be observed?*
Through two message types that workflows put on the SDK's `query()` stream: `TaskProgressMessage` and `TaskNotificationMessage`.

*Will the Claude Cookbook's `agent_visualizer` helpers display those events?*
They will not, because neither type is covered by them. A workflow logger has to branch on both itself:

```python
async for msg in query(prompt=prompt, options=options):
    if isinstance(msg, TaskProgressMessage):
        print(msg.usage.get("total_tokens", 0))
    elif isinstance(msg, TaskNotificationMessage):
        print(msg.status, msg.summary)
```

Many subagents use substantially more tokens than a single agent, which makes the token count in the progress events worth watching during a large run.